When an application built on Claude Managed Agents (beta) creates sessions for different users and each user has their own credentials, the developer needs a way to register those credentials per user. The feature built for this is vaults. A developer who asks how to handle authentication for individual users at the point of creating a Managed Agents session should therefore look to vaults as the mechanism.